An auction house catalogs antiques with a TypeScript service on the Claude API. Its engineering lead schedules one afternoon to move billing to Google Cloud, assuming that the existing Anthropic account simply gets a new payment method.

Setup of Claude Models on Google Cloud (Anthropic managed) works differently: it creates a new Anthropic organization, separate from any the company already has. The plan has to allow for what doesn't come along.

- Workspaces and Console settings don't carry over.
- Files, skills, batches and Managed Agents resources stay in the old organization.
- A Zero Data Retention arrangement, where one exists, doesn't carry over.

So the lot photos uploaded as files and the agents built with Managed Agents remain where they were. The workspace ID for `ANTHROPIC_GOOGLE_CLOUD_WORKSPACE_ID` comes from the new organization's Console, under Settings > Workspaces.